`ant beta:sessions connect <session-id>`, the `ant` CLI command for attaching a terminal to a Claude Managed Agents session, is read-only in two cases: when the session is `terminated` and when it is archived. The transcript can be viewed in those cases, but the ways of stepping in (sending a message, interrupting the agent, allowing or denying a tool call) are unavailable.